**Where an agent's finished text is found**

The final answer from an agent loop on the Claude API comes out of content blocks. Your code goes through `response.content`, checks the type of each block, and pulls the `text` attribute from those whose type is `"text"`. With the answer collected, the loop exits through `break`. The signal to do all this is a `stop_reason` of `end_turn`, meaning Claude has finished. One way to write the branch inside the loop with the Anthropic Python SDK:

```python
if response.stop_reason == "end_turn":
    texts = [block.text for block in response.content if block.type == "text"]
    for text in texts:
        print(text)
    break
```